**The `/setup` command in the Databricks plugin**

`/setup` is a command in the Databricks plugin for Claude that sets up authentication for the Databricks CLI.

```
/setup
```

It works in three steps. First comes an install check. Next it creates a profile, which can use OAuth, a PAT (personal access token) or a service principal, and which can be workspace-level or account-level. The final step verifies the result.